Which parts make up a particular assembly, and in what quantity? Claude can answer that kind of question from a company's own records by following the links between parts and assemblies, and it can likewise find and search service tickets and equipment. It does this through the connector for Motherboard, the service knowledge platform for field service teams, which is listed in Claude's marketplace.